The Canvas API is available in the Zoom Video SDK for Windows and macOS but not in the Linux version, according to the `video-sdk/linux` skill of the partner-built Zoom plugin for Claude (GitHub repository anthropics/knowledge-work-plugins). The skill flags this as critical. On Linux, the only rendering option is the Raw Data Pipe, which delivers raw video frames in YUV420 format. Windows and macOS developers have both the Canvas API and the Raw Data Pipe available.